**Length cuts on `displayName` and `description`**

`displayName` in a plugin manifest can come from the frontmatter `name` of a top-level `SKILL.md`, provided that frontmatter declares plugin components under a manifest key such as `commands`. On upload through the Claude Enterprise Plugins API, the server keeps the first 64 characters of that name. A `description` taken from the same file keeps its first 500 characters. Any value that `plugin.json` also sets is taken from `plugin.json`.